# Design note: what a Compliance API 404 lets us record

Our sync job reads from the Claude Compliance API and stores a state for each resource. The first draft wrote "deleted" on any 404 `not_found_error`. This note explains why the job now stores "not readable" until other evidence arrives.

**Projects.** The API doesn't return every project in the new projects experience, so a not-found error can refer to a project that still exists. The Activity Feed, the API's record of events, leaves a gap in the other direction: a project deleted by the organization's retention policy produces no `claude_project_deleted` activity. A missing deletion event cannot move a project back to "active".

**Local sessions (run on users' machines).** Both `GET /v1/compliance/apps/sessions/local/{session_id}` and the same path with `/messages` reply `Local session not found.` for four causes: zero data retention in effect for the session, all activity aged beyond the retention period of the organization that ran it, a session that never existed, or a session outside the organizations the key can read, such as one under another parent organization. The message never says which, so the job records no reason.

**Remote sessions (run in the cloud).** `GET /v1/compliance/apps/sessions/remote/{session_id}/messages` replies `Remote session not found.` for a nonexistent or deleted `cse_...` session, for one in an unreadable organization, and for one whose `status` is `pending` and so lacks a transcript. Marking that last case deleted would discard a session about to start.

**Deleted project documents.** The `claude_project_document_uploaded` activity supplies the uploader, the time, and the project. It omits the document's name, so the name field must accept an empty value for rows rebuilt from that activity.